A YUV420 (I420) frame has a total size of width × height × 1.5 bytes, as given in the Zoom plugin's Raw Video Capture example for the Zoom Video SDK on Windows. At 720p (1280×720) the formula yields 1,382,400 bytes, or about 1.3 MB per frame. The Y buffer, which holds luminance, accounts for 921,600 of those bytes, and the U and V buffers, which hold chrominance, account for 230,400 bytes each.